**I've got NaN values in my cell type proportions after spatial deconvolution with scvi-tools. I assume that's over-smoothing and I need to tune the model?**

No, the scvi-tools skill in Anthropic's bio-research plugin gives a different diagnosis. Its spatial deconvolution reference attributes NaN proportions to missing cell types, and the fix it lists is to ensure that all expected cell types are present in the single-cell reference, meaning the annotated single-cell dataset used to estimate proportions at each spot. Over-smoothing is the cause it assigns to another symptom, all spots coming out as the same type. To see which types the single-cell reference holds, inspect its annotation column:

```python
cell_types = adata_sc.obs['cell_type'].unique()
```